**When I cancel a Message Batch, do I just get an empty success response, or is there something to parse?**

There is a body to parse. The Claude API's Cancel a Message Batch endpoint, `POST /v1/messages/batches/{message_batch_id}/cancel`, returns a `MessageBatch` object. An example 200 response:

```json
{
  "id": "msgbatch_013Zva2CMHLNnXjNJJKqJ2EF",
  "archived_at": "2024-08-20T18:37:24.100435Z",
  "cancel_initiated_at": "2024-08-20T18:37:24.100435Z",
  "created_at": "2024-08-20T18:37:24.100435Z",
  "ended_at": "2024-08-20T18:37:24.100435Z",
  "expires_at": "2024-08-20T18:37:24.100435Z",
  "processing_status": "in_progress",
  "request_counts": {
    "canceled": 10,
    "errored": 30,
    "expired": 10,
    "processing": 100,
    "succeeded": 50
  },
  "results_url": "https://api.anthropic.com/v1/messages/batches/msgbatch_013Zva2CMHLNnXjNJJKqJ2EF/results",
  "type": "message_batch"
}
```

The example carries the batch `id`, five timestamps (`archived_at`, `cancel_initiated_at`, `created_at`, `ended_at` and `expires_at`), the `processing_status`, the `request_counts` tallies, a `results_url`, and `type` set to `"message_batch"`. The number of canceled requests is the `canceled` value inside `request_counts`.